Members of a law firm's research team have turned on the mode that puts Cowork's features inside claude.ai chat. A knowledge manager wants to know whether their drafting skill was used more in ordinary conversations or in Cowork sessions on a given day.

That mode is Chat and Cowork unified, and the Claude API's beta Analytics API records a skill's use in it on one day with `BetaAnalyticsSkillChatCoworkUnifiedMetrics`. The object has two parts: `chat` holds the skill's use in chat conversations, and `sessions` holds its use in Cowork sessions.

Two more objects describe each side. `BetaAnalyticsSkillChatCoworkUnifiedChatMetrics` covers a skill's use in chat conversations, and `BetaAnalyticsSkillChatCoworkUnifiedSessionsMetrics` covers its use in Cowork sessions, both recorded while members had Chat and Cowork unified turned on. He compares `chat` with `sessions` to answer his question.